A first-year analyst is handed a long sale document on a distribution company and is unsure which details his seniors will ask about.

The first step of the `deal-screening` skill, in the private-equity plugin of Anthropic's anthropics/financial-services repository, gives Claude a fixed list to extract from a CIM (confidential information memorandum), teaser or description:

- Company name, location and sector/subsector
- What it does, in 1-2 sentences
- Financials: revenue, EBITDA (earnings before interest, taxes, depreciation and amortization), margins, growth rate
- Deal type
- Asking price or valuation: the multiple, plus enterprise value if stated
- Seller motivation, meaning why they are selling now
- Management: rolling or exiting
- Key customers and concentration risk
- Key risks: the obvious red flags

These facts come first because the next step tests the deal against the fund's investment criteria.